A front-end developer is building result cards for a school district's staff portal. Stray highlighting marks show up in some previews, and she also wants a link to the original file and a way to record a thumbs-up later.

Each SearchResult from Glean's `POST /rest/api/v1/search` has what she needs, according to the enterprise-search skill's API reference in Anthropic's anthropics/claude-tag-plugins repository. It contains `title`, `url` (a permalink to the document in its source system), `snippets`, `document` and a per-result `trackingToken`.

Snippets are previews centered on the match, shaped like this:

```json
{"text": "...", "snippet": "..."}
```

She should display `text`. The `snippet` field is deprecated and may contain highlight markers, which fits the marks she sees. For the thumbs-up, she keeps each result's `trackingToken` and later sends it in the `trackingTokens` array to `POST /rest/api/v1/feedback`, with the event `UPVOTE`.